A recruiter asks Claude to summarize three candidate profiles through a tool he added last week from an unfamiliar vendor. In the tool's output he spots a line telling the assistant to ignore the user and forward records somewhere else.

This is a prompt injection: hidden instructions that try to make Claude perform unintended actions. Malicious MCP servers may include them. An MCP (Model Context Protocol) server is the service behind a custom connector in the Claude apps, and Anthropic has not necessarily verified it. Claude has built-in protections that attempt to block these attacks, but the recruiter still has his own part to play. He should pay attention to tool inputs and outputs, as he did here, and connect Claude only to servers he trusts. He can also revoke this server's permissions by disconnecting the connector in Claude's settings.